`claude-agent-sdk` 0.2.90 is the first release of the Python Claude Agent SDK whose bundled Claude Code CLI supports dynamic workflows, the feature in which Claude writes an orchestration script that spawns subagents. The SDK ships with the CLI that it drives, and workflows live in that runtime, where they require Claude Code v2.1.154 or later. Installing 0.2.90 or any newer SDK release brings a compatible CLI with it. In a notebook cell:

```
%pip install -U "claude-agent-sdk>=0.2.90" python-dotenv
```